**Briefing: the Google Business Profile by Markifact plugin**

Google Business Profile by Markifact is a plugin with a listing in the Claude marketplace on claude.com. Its stated purpose fits in one line: "Manage reviews, posts and profiles in Claude." The listing calls the tool that carries out this work "Markifact's Google Business Profile MCP," and it describes what that MCP does in two groups.

The first group consists of actions that alter a profile. Markifact's listing says that the MCP replies to reviews, that it publishes posts and photos, and that it updates hours and business details. These line up with the three things named in the plugin's purpose: replies belong to reviews, publishing belongs to posts, and edits to hours and details belong to the profile itself.

The second group is reporting. According to the same listing, the MCP reports on three measures, which are calls, directions and views, and it gives them per location.

One condition applies to all of the changes that the plugin makes. In the listing's words, "Every change waits for your approval." A reply to a review, a new post or photo, or an edit to opening hours is therefore held until the user has approved it.

These descriptions all come from the plugin's marketplace listing, so they are the listing's own account of what Google Business Profile by Markifact does.